**Will the existing model ID work?**

An auction house's cataloging agent has `claude-sonnet-4-6` in its configuration. The developer now wants it to coordinate several other agents in one session and wonders whether that forces a model change.

It does not: multiagent orchestration in Claude Managed Agents (beta, header `managed-agents-2026-04-01`) supports `claude-sonnet-4-6`. The full list of supported models:

- **Sonnet:** `claude-sonnet-5-6`, `claude-sonnet-5-5`, `claude-sonnet-5`, `claude-sonnet-4-6`
- **Haiku:** `claude-haiku-5-5`, `claude-haiku-4-5-20251001`
- **Opus:** `claude-opus-5-6`, `claude-opus-5-5`, `claude-opus-5`, `claude-opus-4-8`, `claude-opus-4-7`, `claude-opus-4-6`, `claude-opus-4-5-20251101`
- **Mythos:** `claude-mythos-5-2`, `claude-mythos-5-1`, `claude-mythos-5`, `claude-mythos-preview`
- **Fable:** `claude-fable-5-2`, `claude-fable-5-1`, `claude-fable-5`

The cataloging agent keeps its model and gains a `multiagent` block in its definition, such as `{"multiagent": {"type": "multiagent_20261001"}}`. On Amazon Bedrock that block takes only the `coordinator` type.